**How big is Anthropic's sample set of intent labels for routing tickets with Claude, and how is it organized? I'd like a sense of scale before drafting ours.**

It has two levels: twelve user intent categories, each holding three or four subcategories. The twelve are technical issue, account management, product information, user guidance, feedback, order-related, service request, security concerns, compliance and legal, emergency support, training and education, and integration and API. A few placements show how the lower level works:

- Password resets and billing inquiries belong to account management.
- Software bugs and performance problems belong to technical issue.
- Returns and exchanges belong to order-related.

These categories are offered as examples.